A consultant finishing a Windows meeting client for an architecture firm has written eight meeting callbacks, yet the listener class still will not compile. He is sure that he covered every cross-platform event.

The ninth method of `IMeetingServiceEvent`, the Zoom Meeting SDK's meeting event interface, is missing. `onAppSignalPanelUpdated` fires when the app signal panel is updated, and it sits in an `#if defined(WIN32)` block. The Virtual Method Implementation Guide in the partner-built Zoom plugin, part of Anthropic's knowledge-work-plugins repository, says that it is Windows-only but must be implemented on Windows. A single missing pure virtual method, one declared with `= 0`, causes abstract class errors at compile time. He adds it to his listener class:

```cpp
#if defined(WIN32)
    void onAppSignalPanelUpdated(IMeetingAppSignalHandler* pHandler) override;
#endif
```

If the app has no use for the event, the guide allows an empty stub as the implementation.